Rafael writes software for a logistics firm. Whenever someone asks his Claude assistant about a shipment, his code first guesses from keywords which database query to run and then stuffs the result into the prompt. He would prefer that Claude work with his functions instead.

The subject to study is tool use, taught in the "Tool use with Claude" module of the Claude Academy course "Claude with Google Cloud's Vertex AI". Its core lessons cover tool functions, tool schemas, handling message blocks and sending tool results. They continue with multi-turn conversations with tools and using multiple tools, which matters to Rafael because he has several lookups to connect.

The same module also has lessons on the batch tool, tools for structured data, the text edit tool and the web search tool.